**Q: Where does an MCP deprecation actually show up once it's approved?**

In four places in the draft Model Context Protocol specification. SEP-2596 (Final, created 2026-04-17) lists these changes, made when the deprecation SEP reaches Final:

- The feature's `schema.ts` entry gains a `@deprecated` JSDoc tag that references the deprecation SEP and the revision in which the deprecation takes effect.
- The specification prose for the feature gains a deprecation notice carrying that same information.
- That revision's `changelog.mdx` gains an entry under a "Deprecated" heading.
- The deprecated registry, the page listing all Deprecated features, gains a row with the SEP, the revision, the migration path, and the earliest removal.

These edits schedule the deprecation; the feature becomes Deprecated only when that revision is released as Current.